After Claude finishes generating, an application can learn what text was produced, how many tokens (small chunks of text) went in and came out, and why the output ended where it did. All three answers arrive together in the structured response from the Anthropic API: the text is the message, the input and output token count is the usage, and the explanation for the ending is the stop reason.